`server_tool_use` blocks differ from client `tool_use` blocks in who does the work. The Claude API runs a server tool internally, so the developer sends no `tool_result` for it. Its result block, such as `web_search_tool_result` for web search, comes after the call in the same assistant turn and is matched to it by `tool_use_id`. One exception applies: if Claude also calls a client tool at that moment, the server call shows up with no result, and the API runs it once the next request returns the client `tool_result` blocks.